**Briefing: Approval and Reply Handling in Meerko**

**What it is.** The Claude marketplace lists Meerko at claude.com/marketplace/plugins/meerko and describes the plugin as "the open-source outbound engine". By that description, it locates B2B (business-to-business) leads, checks their work emails, sends sequences of emails, and then sorts the replies and answers them.

**Where the mail comes from.** Sequences go out from the user's own Gmail or Outlook.

**Who approves the mail.** The listing states: "By default every email waits for your approval." This is described as the default behavior.

**How replies are handled.** The triage-replies component does two things with new replies. It sorts them by intent, and it drafts answers for the user to approve. To do this it uses the Meerko MCP (Model Context Protocol) server.

**How progress is viewed.** A separate component, pipeline, shows who is interested, booked and won. It also shows what needs the user's attention. Like triage-replies, it uses the Meerko MCP server.

**Which to reach for.** The two components answer different questions. When the question is what new replies are about and how to respond to them, triage-replies is the match, since it produces the sorting and the draft answers. When the question is who has shown interest, who has been booked, who has been won and what still needs the user, pipeline is the match.